A customer may want the Claude usage inside a partner's product charged to its own Claude Platform organization without handing over an API key. Anthropic offers this for those partner products that support it, as a beta feature kept distinct from purchases made through Claude Marketplace. The name of the feature is linked billing.